Rosa runs operations at a catering company and is an Owner on its Claude Team plan. To let staff use their work logins, she has to show Anthropic that the company's email domain belongs to it. That is domain verification, the step that must be done before single sign-on (SSO) can be configured for the domain.

She opens **Organization and access** at claude.ai/admin-settings/organization and does the following:

1. In the **Domains** section, she clicks "Add or edit domains."
2. In the **Update organization email domains** modal, she types the domain and clicks "+", repeating for any others.
3. She clicks "Save."
4. The domain now appears under **Domains**, and she clicks "Verify" to its right.
5. She enters the domain in the text box and clicks "Continue."

A setup screen then shows the DNS TXT record she needs to publish.